**Registering your own bucket with the Claude API**

An organization that wants to register a bucket from its own cloud account with the Claude API should expect two stages. Registration saves the record as `pending_configuration`, meaning unverified, and the bucket is verified later, on activation. A successful registration response therefore doesn't show that the bucket has been verified. The registration step is the beta method Create External Storage, called with `POST /v1/organizations/external_storage` and the header `anthropic-beta: efs-2026-10-01`.